Installing the Claude GitHub App on a repository does more than let Claude Code cloud sessions reach it when it's private. The installation also enables a pull request feature for that repository, called Auto-fix. The dependency runs per repository, so a team that wants Auto-fix should confirm that the Claude GitHub App is installed on each repository where its pull requests live.